**Several workspaces in one condition**

*Two Claude workspaces need our AWS KMS key. Do I duplicate the condition block, and does the compartment check just go under `StringEquals` with the org ID?*

No to both. In the workspace-limited `AllowAnthropicCMEKCrypto` statement, each ID has its own operator. The Anthropic organization ID uses `StringEquals` on `kms:EncryptionContext:anthropic:org_uuid`. Workspace compartment IDs use `StringEqualsIfExists` on `kms:EncryptionContext:anthropic:compartment_uuid`. Both keys take an array, so your two workspaces share one list:

```json
"Condition": {
  "StringEquals": {
    "kms:EncryptionContext:anthropic:org_uuid": ["<ORGANIZATION_UUID>"]
  },
  "StringEqualsIfExists": {
    "kms:EncryptionContext:anthropic:compartment_uuid": [
      "<COMPARTMENT_UUID_1>",
      "<COMPARTMENT_UUID_2>"
    ]
  }
}
```

The compartment array must include every workspace that uses the customer-managed encryption key (CMEK), because an unlisted workspace can't use it.